**I've negotiated SaaS deals for years and want to take a hard line on AI training. What strict options does the commercial-legal plugin's interview offer on privacy policies, anonymization and vendors who serve our competitors?**

The cold-start interview, the setup conversation of the commercial-legal plugin in Anthropic's claude-for-legal repository, offers a strict choice on each. For implicit training grants made by incorporating a privacy policy, you can refuse if the policy can change unilaterally. On the anonymization standard, you can require a named standard (GDPR Recital 26, HIPAA Safe Harbor) in place of "anonymized" without a definition. For competitive contamination, you can require a competitive-isolation commitment when the vendor serves competitors. Looser answers are offered too, including "don't care" on all three and "case-by-case" on competitive contamination.